Only a handful of people work at Aisha's photo-editing startup, and she assumes the back-office machinery of bigger companies can wait until headcount grows, even though her user base is heading toward millions. Anthropic's Founder's Playbook, its guide to building an AI-native startup, says otherwise. A company at the Scale stage generally needs organizational infrastructure like hiring, payroll, accounting and legal operations, regardless of how many people are running it. The guide contrasts this with the earlier Launch stage, when systematizing operations meant automating the workflows that consumed founder attention. A Scale-stage startup needs to grow a broader and in some ways more consequential array of operational functions. The guide's examples, which it offers as a partial list, are financial reporting, compliance monitoring, contract management and customer support.